**Q: I'm new to this. I thought the MCP Inspector Docker image was only the browser UI. Can I use it to list a server's tools from the terminal?**

Yes. The image defaults to the web UI, but passing `--cli` after the image name runs the MCP Inspector's command-line mode:

```bash
docker run --rm ghcr.io/modelcontextprotocol/inspector --cli <target> --method tools/list
```

Replace `<target>` with an ad-hoc target, meaning a server you describe directly on the command line. It takes one of two forms. For a stdio server, a process that the Inspector spawns, give the command as positional arguments. For an HTTP server, give `--server-url <url> --transport http`:

```bash
docker run --rm ghcr.io/modelcontextprotocol/inspector --cli \
  --server-url https://api.example.com/mcp --transport http --method tools/list
```